Each morning Priyanka, the lone business developer at a small cybersecurity training firm, repeats the same search for public agencies seeking staff training. On busy days she forgets, and she worries about missing something new.

She can hand the repetition to Civic IQ, a Claude marketplace listing that offers sales intelligence for selling to US state and local government. Civic IQ can save a search as an alert and then email the user new results, either daily or weekly. Priyanka would run her search in plain language inside Claude, ask for it to be saved as an alert, and pick one of the two frequencies. The listing's tools include `create_alert`, `list_alerts` and `delete_alert`.

Alerts are part of Civic IQ's paid plans. The free plan offers RFP search, signal search and limited contact lookups, so Priyanka would need a paid plan to receive the emails.